**Questions about the tl;dv connector in the Claude marketplace**

*I keep seeing "tl;dv" in the Claude marketplace. What is it, and which video call tools does it work with?*

tl;dv is an AI notetaker and meeting recorder, and it works with Google Meet, Zoom and Microsoft Teams. In the Claude marketplace it appears under the full name "tl;dv - AI Note Taker & Meeting Recorder: Transcripts, Summaries & Meeting Minutes", with the tagline "Meeting transcripts, notes & action items in Claude". tl;dv is the product that records and takes notes on calls, and its listing invites you to ask Claude about any meeting that tl;dv has recorded.

*If I add the tl;dv connector, Claude will join my Zoom calls and record them for me, right?*

No. Recording is tl;dv's job. The tl;dv connector gives Claude read access to material that tl;dv has already captured: meeting transcripts, AI notes, summaries and highlights. Claude works from that existing record when you ask about a meeting. The reach is wider than your own calendar, though. Besides your own calls, the connector covers calls that have been shared across your team and your company, so you can ask about a shared meeting you were not in.

*Tool names for the tl;dv connector?*

There are five tools, listed in the Claude marketplace under these exact names:

```
get-meeting-metadata
get-meeting-notes
get-meeting-transcript
get-user-profile
search-meetings
```

Three of them concern a meeting's contents or details (metadata, notes and transcript), one concerns the user profile, and one is for searching meetings. All of them sit inside the connector's read access to what tl;dv, the AI notetaker for Google Meet, Zoom and Microsoft Teams, has already captured.

*My understanding is that with tl;dv connected I can search past meetings by who was speaking, not just by subject. Is that correct?*

Yes. According to the tl;dv connector's listing, you can ask Claude to search your meeting history by topic, by client or by speaker. The listing names three other broad kinds of request alongside search: pulling meeting minutes, extracting action items and decisions, and drafting follow-ups. All of these draw on the transcripts, AI notes, summaries and highlights that tl;dv has recorded from your calls and from calls shared across your team and company.

*I'm new to this and just have one meeting I need to deal with. What sorts of things could I actually type to Claude?*

For a single call, the tl;dv connector's listing suggests five kinds of request, each with a sample prompt. To pull a transcript: "Get the transcript from yesterday's product sync." To summarize the meeting and its action items: "What were the action items from the Acme kickoff call?" For formatted minutes: "Turn Monday's steering committee call into formatted minutes." To jump to the highlights: "What were the key moments in the Northwind demo?" And for a follow-up email based on the call: "Draft a follow-up to Northwind based on the demo call."

*I assume the tl;dv connector only handles one meeting at a time, so it's no help after a week off?*

That assumption is mistaken. The tl;dv listing suggests several requests that span many meetings. For catching up after an absence, its example is "Give me the notes from the three calls I missed while I was out." You can also ask Claude to find every meeting where a topic came up, as in "Find every meeting where we discussed the pricing change." A third suggestion is preparing for an upcoming meeting by reviewing earlier commitments: "What did we promise Acme on the last two calls?"

*I've run sales teams for years and we already record discovery calls in tl;dv. What does the Claude connector suggest for customer-facing work?*

Four uses in the tl;dv connector's listing fit sales and customer work. One is reviewing sales calls, for example "What objections came up across our discovery calls this quarter?" Another is tracking which customers requested a feature: "Which customers asked for SSO in the last 60 days?" You can follow a deal end to end with "Summarize every call in the Contoso deal from first touch to now." Finally, for user interviews, the listing offers "Pull the themes from this month's customer interviews."

*Am I right that managers and recruiters could use tl;dv with Claude too, say for performance reviews or comparing candidates?*

Yes, the tl;dv connector's listing suggests both. For a 1:1 or performance review built from past 1:1s, its example prompt is "Summarize my 1:1s with Dani over the last quarter." For screening recruiting interviews, it offers "Compare how each candidate answered the design question." Two more team uses appear as well: recapping a standup or team meeting ("What did the team commit to in Tuesday's standup?") and turning a webinar or training call into notes ("Key points from Thursday's onboarding session.").